The sales team at a research-assistant vendor has drafted an email announcing that eligible customers' prompts will no longer be stored. The engineer has linked the AWS account, opted it in and set the Amazon Bedrock retention mode to `none`, and sales asks whether the email can go out today.

It has to wait. Offering zero data retention (ZDR) to end customers on Amazon Bedrock has one last step. First, the company asks its Anthropic account team to confirm that ZDR is on. Then it moves the Claude traffic of eligible end customers to that AWS account, with each customer's user profile ID in the request body. End customers must not be told that ZDR applies before that.

Since ZDR on Amazon Bedrock applies to a whole AWS account, customers who aren't eligible and the company's own usage stay in another account that isn't opted in.